Most of Claude's responses conform to the schema they were given, but a rare one won't, and an application needs a way to notice. Models later than Claude 5.5 can report the problem in the stop reason, the field that explains why a turn ended. If the Claude SDK's tool runner (beta) is driving your tool calls, take the last message it produced and test whether it stopped with `schema_enforcement_failed`. A TypeScript check looks like this:

```typescript
const finalMessage = await runner;
if (finalMessage.stop_reason === "schema_enforcement_failed") {
  console.warn("Output missed the schema.");
}
```